Fernando Nwosu uses Claude Code in VS Code over Google Vertex AI. Background sub-agents used to flood his chat with every step, and the visuals drawn by his team's mod didn't show up in his chat panel.

The VS Code extension addressed both in Claude Code 2.1.304. Background sub-agents now appear as one status line under their Agent card and no longer stream each step into the chat. When Fernando wants the details, the full transcript stays available in `/tasks`. The release also added mod drawing in the chat panel for sessions on Amazon Bedrock, Google Vertex AI and Microsoft Foundry, for sessions behind an LLM gateway, and for sessions with telemetry turned off. His Vertex AI session is one of those.